**The end-to-end test in the Claude Cookbook latency notebook**

The end-to-end test in "Multi-agent teams under latency pressure and budgets" (Claude Cookbook, Python, September 18, 2026) is a single short run that checks the wiring before you add your own tools. It is not an example task. `TASK_TOOLS`, the list for your task tools, is empty, so the team relies on the model's own knowledge and the question orders the lead to spawn helpers to produce something to inspect.

```python
QUESTION = (
    "Wiring check. Spawn one helper for each of these four sorting algorithms: quicksort, "
    "mergesort, heapsort and timsort. Have each report the average and worst-case time complexity and whether "
    "the sort is stable. Then put the four reports in one small table, and say on the first line "
    "which of the four Python's built-in sort uses."
)
```